**Where a new session's first turn appears in a trace**

Creating a Managed Agents session with non-empty `initial_events` starts the agent's first turn, and OpenTelemetry records that turn, plus any retry of it, as `anthropic.session.turn` spans. They sit under the Claude API's span for the create request, next to MCP client spans. That API span is in turn the child of the span emitted by the Anthropic SDK. Both the SDK span and the API span are called `anthropic.sessions.create`.